**How can I tell that a tool call is waiting for my go-ahead?**

*Claude Managed Agents, Go. My session sits there after a tool call. I figured only `always_ask` tools pause, and mine is on `auto`. What do I check?*

A call under `auto` can pause too. There are two cases in which a tool call stops for your decision: the permission is `always_ask`, or it is `auto` and no determination was made. Both look the same on the event stream in the Go SDK's beta API, where the event's `EvaluatedPermission` equals the `Ask` constant.

```go
for stream.Next() {
    current := stream.Current()
    if current.EvaluatedPermission == anthropic.BetaManagedAgentsAgentEvaluatedPermissionAsk {
        fmt.Println("paused tool call:", current.ID)
    }
}
```

The field is read straight from the union value that `stream.Current()` returns, so the check can sit ahead of your `AsAny()` type switch. When it matches, answer by sending a tool confirmation event.